Six tool names that start with `discovery_` belong to Discovery research in Rampify, an SEO and AI search visibility plugin for Claude. Two of them use the prefix `discovery_record_`: `discovery_record_filed_spec` and `discovery_record_keywords_derived`. The remaining four use `discovery_submit_`, namely `discovery_submit_clarify_answers`, `discovery_submit_profile_enrichment`, `discovery_submit_prompts` and `discovery_submit_subagent_results`. Discovery research is the Rampify feature that tracks whether a business appears, and which sites are cited, when Claude answers buyer questions.